Daniel is new to Claude Code and wants to browse add-ons without memorizing shell subcommands. Later he tries the same thing inside a scripted one-shot run and gets turned away.

For browsing, the tool is the plugin panel. In an interactive terminal session he types:

```text
/plugin
```

The panel opens on the **Discover** tab. `/plugins` and `/marketplace` are aliases and do the same thing.

His scripted attempt failed because, in a `claude -p` run, Claude Code replies that `/plugin` isn't available in this environment. For scripts, Daniel should use the `claude plugin` subcommands, which run from a shell or script outside a session and install and manage plugins without opening the panel.